**Key benefits of @zoom/videosdk-react**

`@zoom/videosdk-react`, the official React SDK for the Zoom Video SDK, has five key benefits according to the Zoom plugin's React hooks reference in anthropics/knowledge-work-plugins. "Simplified State" refers to automatic participant state management. "Reference Stability" means the hooks maintain stable references. "TypeScript Support" means full type definitions are included. "Flexible" describes using the package alongside the core SDK. "Customizable" means the components accept standard React props.